"Data shows X" is an observation and "this suggests Y" is an interpretation, and Anthropic tells Claude to keep the two apart in every warehouse analysis. Safe division and flagged limitations are required alongside that distinction. Two things are forbidden outright: inventing data or columns, and speculating past what the data supports. Anthropic groups these rules under the heading Data Integrity Requirements in the warehouse skill skeleton attached to its June 3, 2026 article on self-service analytics with Claude.